Benedikt has just moved his newsroom's Claude Desktop on third-party (3P) deployment to a different LLM gateway. An editor's session now ends with `Prompt is too long` and nothing after it. A researcher sees a request-too-large error written in the gateway's own words.

These are different from the card `Your context window is full`, which follows `Prompt is too long · automatic compaction failed: …` and means that a request to summarize the conversation failed. Neither message in the newsroom contains `automatic compaction failed`. For `Prompt is too long` without those words, or for the gateway's own request-too-large error shown in the session, Benedikt first checks two gateway requirements: the one for usage fields and the one for error forwarding. If the gateway meets both, the "Prompt is too long" entry in the Claude Code error reference covers the other causes.